The internal-investigation skill of the employment-legal plugin, in Anthropic's claude-for-legal repository, tells Claude to confirm before opening a matter whether the investigation is attorney-directed. If it is not, Claude is to flag the question to the attorney before creating any log or file. The skill explains that the privilege analysis changes materially, and its default labeling may be misleading, when HR runs the investigation with legal in an advisory role or when it was not initiated at counsel's direction for the purpose of obtaining legal advice.